**The report says four hosts, but Claude uses five**

A moving company's developer exports a Bundle's host rules for her manager. Claude visibly queries the scheduling service, which needs a key, yet that host appears nowhere in the export.

The export came from listing a Claude Tag Bundle's domain entries, its allow and block rules for hosts. That list leaves out hosts that credentials allow. To audit the Bundle properly, she should read its credentials as well and combine the two results.

The list is broader in another respect: it includes entries that people added in claude.ai, so she may see some that her scripts never created. Some entries can be read-only, and the API can't update or delete those. Each entry has a `read_only` field. The Claude Tag API is in beta and available to Claude Enterprise organizations only.